**Q: If I make an RBAC Group through the Claude API, what source type does it end up with?**

It gets the source type `"direct"`. The endpoint is Create RBAC Group:

```
POST /v1/organizations/rbac_groups
```

This call creates an RBAC Group in the Claude Enterprise tenant, and the beta API reference states that groups created via the API have source type `"direct"`. That value distinguishes them from groups provisioned by an identity provider, which have source type `"scim"`. The distinction matters later, because a `"scim"` group cannot be modified via the API, its membership cannot be modified via the API either, and it cannot be deleted via the API while a directory is connected.